**Doesn't `meeting:read:token` also cover the join token for recording a Zoom meeting locally?**

Not according to the granular OAuth scopes reference in the Zoom plugin for Claude, a partner-built plugin in Anthropic's knowledge-work-plugins repository. It lists `meeting:read:token` for the "Get meeting's token" endpoint and a different scope, `meeting:read:local_recording_token`, for getting a meeting's join token for local recording. The suffixes differ too. `meeting:read:token` appears with both `:admin` and `:master` variants, whereas `meeting:read:local_recording_token` appears with `:admin` alone. The same "In-Meeting Features" table gives `meeting:update:in_meeting_controls` for using in-meeting controls, and that scope has both `:admin` and `:master` variants.